A backend developer has just joined a team that keeps some projects on GitHub and others on GitLab. She spends most of her day in Claude Code and wants automated review of her changes that covers both hosts, without adopting one tool for each.

Greptile fits that need. It is an AI-powered code review agent that integrates with both GitHub and GitLab, so her projects on either host fall within what it supports. Greptile is listed as a plugin on the claude.com plugin marketplace, at https://claude.com/marketplace/plugins/greptile, and the plugin is meant for use from Claude Code. To get started, she opens that listing, installs the plugin, and sets up a Greptile API key. From then on she works with Greptile's reviews by typing plain-language prompts in Claude Code.